One volunteer assignment went missing from a marathon organizer's screen after a network blip. The PHP code had caught up on what the agent did earlier and only afterwards started listening again, so anything that happened between those two steps was never seen. A Claude Managed Agents event stream delivers only events that occur after it opens. In the PHP SDK (beta namespace), the reconnect order is therefore `streamStream()` first and `events->list()` second. The open stream buffers live events while the history is read. Some events can then show up in both places, and those are filtered out by event ID.

```php
$streamingClient = new GuzzleHttp\Client(['stream' => true]);
$stream = $client->beta->sessions->events->streamStream(
    $session->id,
    requestOptions: ['transporter' => $streamingClient],
);

$seenEventIds = [];
foreach ($client->beta->sessions->events->list($session->id)->pagingEachItem() as $event) {
    $seenEventIds[$event->id] = true;
}
// now tail $stream, skipping IDs in $seenEventIds
```